**Lightning talk transcript: "Your agent is on step 300. Now what?"**

Good afternoon. Picture a Claude agent deep into a long task, with a transcript creeping toward the context window limit. Claude Platform's answer is compaction: older context gets summarized automatically as the limit nears, and the effective context length stretches accordingly.

You get to choose who starts the summary, and both choices are supported. On-demand compaction puts the timing in your hands. Threshold compaction hands it to the API, which summarizes when input tokens reach a threshold set on your Messages API request. I will spend my remaining minutes on the threshold kind, since people keep asking me whether they can use it.

Start with where you deploy. It is a beta on every platform that has it. Those are the Claude API and Microsoft Foundry; three on the Amazon side, namely Amazon Bedrock, Amazon Bedrock (bedrock-runtime) and Claude Platform on AWS; and two on Google's side, Claude Models on Google Cloud (Anthropic managed) and Claude Models on Google Cloud (Google managed).

Then check your model. Several 4-series models are supported, and here is everything beyond them, grouped by version number:

- Version 5: `claude-fable-5`, `claude-mythos-5`, `claude-opus-5`, `claude-sonnet-5`
- Version 5.1: `claude-fable-5-1`, `claude-mythos-5-1`
- Version 5.2: `claude-fable-5-2`, `claude-mythos-5-2`
- Version 5.5: `claude-opus-5-5`, `claude-sonnet-5-5`, `claude-haiku-5-5`
- Version 5.6: `claude-opus-5-6`, `claude-sonnet-5-6`
- Preview: `claude-mythos-preview`

If your platform and model both appear, add a `compact_20260112` edit to `context_management.edits` and send the `compact-2026-01-12` beta header. Thank you, and I will take questions in the hallway.